**Q: Am I right that Abency can query Google Search Console straight from Claude, so I wouldn't have to open a dashboard?**

Yes. Querying Google Search Console is one of the capabilities that Abency describes in its Claude marketplace listing, and the listing says its functions work in natural language "sin abrir ningún dashboard", meaning without opening any dashboard. The plugin's tool list has four entries with the `gsc_` prefix, matching the initials of Google Search Console: `gsc_keyword_positions`, `gsc_list_sites`, `gsc_search_analytics` and `gsc_top_queries`. Abency is built for marketing agencies and community managers, and one connection serves all of the agency's brands.